**Decision guide: choosing a `model` value for the Claude Messages API**

The `model` body parameter of the Claude Messages API (`POST /v1/messages`) names the model that will complete the prompt. The model descriptions sort the values by kind of work.

**High-volume, real-time tasks.** `claude-haiku-5-5` is the fastest model for these. The Haiku values `claude-haiku-4-5` and `claude-haiku-4-5-20251001` are accepted as well.

**Efficient coding and agents.** That description belongs to `claude-sonnet-5-6`, `claude-sonnet-5-5` and `claude-sonnet-5`. The phrase "best combination of speed and intelligence" belongs to `claude-sonnet-4-6`.

**Coding, knowledge work and long-running agents.** `claude-opus-5-6` and `claude-opus-5-5` offer powerful intelligence for all three. `claude-opus-5`, `claude-opus-4-8`, `claude-opus-4-7` and `claude-opus-4-6` are described as powerful intelligence for long-running agents and coding.

**The most ambitious or hardest problems.** `claude-fable-5-2` is built for the most ambitious work in coding, enterprise workflows and the sciences. `claude-fable-5-1` brings frontier intelligence to ambitious tasks across coding, scientific discovery and enterprise workflows. `claude-fable-5` is the next generation of intelligence for the hardest knowledge work and coding problems.

**Cybersecurity, biology or life sciences research.** The Mythos values serve this area, and two of them carry access conditions. `claude-mythos-5-2`, built for the most demanding cybersecurity and life sciences research, is available through verification programs. `claude-mythos-5-1`, for cybersecurity and biology research, is available through trusted access programs. `claude-mythos-5` also targets cybersecurity and biology research.

After a choice is made, `max_tokens` deserves a second look, since its maximum value differs between models.